With a `gcloud` application default access token and a project in `$ANTHROPIC_GOOGLE_CLOUD_PROJECT`, a workspace can be removed from a Claude telemetry destination's list by sending a `DELETE` to `claude.googleapis.com`. Put the destination's `tdst_...` ID in `$DESTINATION_ID` and the workspace's `wrkspc_...` ID in `$WORKSPACE_ID`:

```bash
curl https://claude.googleapis.com/v1/projects/$ANTHROPIC_GOOGLE_CLOUD_PROJECT/locations/global/claudeOrganization/invoke/v1/organizations/telemetry_destinations/$DESTINATION_ID/workspaces/$WORKSPACE_ID \
    -X DELETE \
    -H 'anthropic-version: 2026-10-21' \
    -H "Authorization: Bearer $(gcloud auth application-default print-access-token)"
```

That request is how Remove a Telemetry Destination Workspace is called on Google Cloud (Anthropic managed).